A meeting-notes product stopped working overnight because spending hit a ceiling. The founder, whose address was used at AWS Marketplace sign-up, received no email and wonders whether alerts are broken.

On Claude Platform on AWS, who is notified depends on what stopped the requests:

| What stopped requests | Who gets the email |
| --- | --- |
| The usage tier's monthly spend cap | The organization's **Email recipients** and the AWS Marketplace sign-up address |
| An organization spend limit | The organization's **Email recipients** only |
| A workspace spend limit | The workspace's **Email recipients** (the organization's if the workspace has none) and the AWS Marketplace sign-up address |

Here the cause was an organization spend limit, the one case that skips the sign-up address. To be told next time, the founder's address goes into **Email recipients** under **Organization limit** at `platform.claude.com/spending/spend-limits`. Workspace recipients are set under **Workspace limits**.